**Email notifications**, on the Spend limits page of the Claude Console (`platform.claude.com/spending/spend-limits`), sets up alerts for when a workspace's spending reaches an amount you choose. After selecting the workspace under **Workspace limits**, click **Add notification** or **Edit** next to **Email notifications**. The option has a condition: Anthropic must bill your organization directly.